A new hire's time in a Claude Console organization can touch six Admin API requests, each a sensitive action (it changes who has access) that needs an `org:admin` access token by default. Paths start after `/v1/organizations`. The person is invited with `POST /invites` and added to a workspace with `POST /workspaces/{workspace_id}/members`. A new role comes from `POST /users/{user_id}` for the organization or `POST /workspaces/{workspace_id}/members/{user_id}` for the workspace. Removal uses those same two per-user paths with `DELETE`.